A developer at a small tutoring company is building a Windows desktop app that joins Zoom lessons, and the tutors want each lesson kept as an ordinary video file on the same computer. The partner-built Zoom plugin in the anthropics/knowledge-work-plugins repository covers this case in the local recording guide for Windows, part of its meeting-sdk skill. According to that guide, the Zoom Meeting SDK handles local recording through an interface named `IMeetingRecordingController`. Local recording captures the meeting's video and audio and writes them to the local disk in MP4 format, which is the kind of file the tutors asked for. In C++, the developer gets the interface from the meeting service, where `meetingService` is an `IMeetingService*`:

```cpp
IMeetingRecordingController* g_recordController = nullptr;
g_recordController = meetingService->GetMeetingRecordingController();
```